# Workload authorization grants in Claude Managed Agents

An MCP server protected by OAuth expects an access token with each call. Workload authorization grants (WAG), part of agent identity in Claude Managed Agents, supply that token in the agent's own name. The agent reaches the server as itself and not as the developer, who has no token or secret to create, store, or rotate. The mechanism is based on the Workload Authorization Grant draft specification, `draft-carleton-workload-authz-grant`.

The feature is in beta on the Claude API under the beta header `managed-agents-2026-04-01`. An organization has to request access at https://claude.com/form/workload-authorization-grants.

## The exchange

The developer's part happens once. They add a credential of type `wag` to a vault, which is the container for credentials that a session references. The response contains an issuer URL in this form:

```text
https://identity.anthropic.com/issuers/iss_abcdefghijklmnopqrstuv
```

This URL identifies the organization in every grant, and all of the organization's `wag` credentials share it. It doesn't open in a browser. The developer registers it with the MCP server's authorization server.

Anthropic does the rest whenever an agent needs a token. When a session calls the MCP server, Anthropic signs a grant, which is a short-lived JSON Web Token (JWT) identifying the agent and the organization. It sends the grant to the authorization server, gets an access token back, and calls the MCP server with that token.

## Whose identity is used

The credential names the server to call and says nothing about the caller. Three agents can use the same vault and still appear as three identities, because each grant carries the agent ID of the agent concerned and each agent receives its own access token.